**Q: If Anthropic's servers produce their own OpenTelemetry spans, I assume I get two separate traces and have to match them to my Claude SDK spans by hand?**

No manual matching is needed. The Claude SDK adds a `traceparent` header to every request it sends. The Claude API reads that header and makes its own span a child of the SDK's span. Both sets of spans (timed steps) therefore end up in a single trace, alongside your own handler and database spans.

Two conditions apply. The server-side spans exist on the Claude API only, and they reach your backend through a destination, meaning an OTLP HTTPS endpoint and auth header registered in the Console. SDK and API tracing were both in beta as of October 13, 2026.